**Planning sheet: SDK class or hand-written handler for computer use**

A team building on Claude's computer toolset (`computer_toolset_20260801`), the current form of computer use, needs code that turns Claude's calls into desktop actions and replies. This sheet sets out what that code involves.

**Starting point for Python and TypeScript.** Begin with the computer toolset class in the SDK. It parses each action and constructs the matching result. The class is in beta, although the toolset itself is GA.

**What a hand-written handler must get right.** The reply format has four rules:

1. One `tool_result` goes back for each call, and it belongs in the next `user` message.
2. `"toolset_name": "computer"` is echoed on each result without exception.
3. `screenshot` and `zoom` are answered with an image.
4. The remaining members need nothing more than `OK`.

If a turn contains `left_click`, `type` and `screenshot`, the reply holds three results: two reading `OK` and one carrying an image.

**How many actions to plan for.** The toolset has 17 member tools, and a bare entry enables the whole set, `zoom` included. A team that doesn't want Claude to call a particular member disables it through the optional `configs` map:

```json
{"type": "computer_toolset_20260801", "configs": {"zoom": {"enabled": false}}}
```

**Image handling.** Two constraints govern screenshots. First, the images have to satisfy the model's image limits before the application returns them. Second, Claude gives coordinates in the pixel space of the full screenshots it was sent. That stays true after a `zoom`, so a team that keeps `zoom` enabled must not interpret the next click relative to the zoomed image.